Anthropic's mcp-builder skill, a guide to creating MCP (Model Context Protocol) servers, gives advice on context management as part of understanding modern MCP design. It says that agents benefit from concise tool descriptions and from the ability to filter and paginate results, and it tells the builder to design tools that return focused, relevant data. The skill also notes that some clients support code execution, which can help agents filter and process data efficiently.